**Reference table: model and platform support for Claude structured outputs**

Twenty model IDs across five families support structured outputs, the Claude Platform feature that constrains Claude's response to a JSON schema supplied in the request. The table groups them by family so that a configured model string can be compared with the exact supported IDs.

| Family | Supported model IDs |
|---|---|
| Fable | `claude-fable-5-2`, `claude-fable-5-1`, `claude-fable-5` |
| Mythos | `claude-mythos-5-2`, `claude-mythos-5-1`, `claude-mythos-5`, `claude-mythos-preview` |
| Opus | `claude-opus-5-6`, `claude-opus-5-5`, `claude-opus-5`, `claude-opus-4-8`, `claude-opus-4-7`, `claude-opus-4-6`, `claude-opus-4-5-20251101` |
| Sonnet | `claude-sonnet-5-6`, `claude-sonnet-5-5`, `claude-sonnet-5`, `claude-sonnet-4-6` |
| Haiku | `claude-haiku-5-5`, `claude-haiku-4-5-20251001` |

Opus has the longest row, with seven entries, and Haiku the shortest, with two. Two IDs end in a date: `claude-opus-4-5-20251101` and `claude-haiku-4-5-20251001`. One carries no version number at all: `claude-mythos-preview`.

The feature's status is stable on each of seven platforms:

| Platform | Status |
|---|---|
| Claude API | stable |
| Amazon Bedrock | stable |
| Amazon Bedrock (bedrock-runtime) | stable |
| Claude Platform on AWS | stable |
| Claude Models on Google Cloud (Anthropic managed) | stable |
| Claude Models on Google Cloud (Google managed) | stable |
| Microsoft Foundry | stable |

Google Cloud appears twice because the Anthropic managed and Google managed offerings are separate entries. Amazon Bedrock also has two rows, one of them for bedrock-runtime, and Claude Platform on AWS is a further entry of its own.